**Code review: a Python result builder for Claude's computer use tool**

The submitted function answers calls from the `computer_toolset_20260801` toolset on the Claude API. Here `handle_computer_action` is the team's dispatcher, which performs one desktop action given its member name and input.

```python
def process_tool_calls(response):
    results = []
    for block in response.content:
        if block.type != "tool_use":
            continue
        try:
            content = handle_computer_action(block.name, block.input)
        except Exception:
            continue
        results.append({"type": "tool_result", "tool_use_id": block.id, "content": content})
    return results
```

**The filter is too wide.** Computer calls are blocks whose `type` is `"tool_use"` and whose `toolset_name` is `"computer"`. If another tool is declared later, its calls would reach the desktop dispatcher. They need separate routing.

**Results lack `toolset_name`.** Each result for a member carries `"toolset_name": "computer"`, whether the action worked or failed.

**Execution continues after an exception.** Claude can send several actions in one turn, called a batch action, and it planned the later ones on the assumption that earlier ones succeeded. Run them in order and stop at the first failure.

**Failures vanish.** The failed call needs an error result, and every skipped call needs one with the halt text. A `failed` flag handles both:

```python
NOT_EXECUTED = "Not executed: an earlier computer action in this turn failed."


def process_tool_calls(response):
    tool_results = []
    failed = False
    for block in response.content:
        if block.type != "tool_use" or block.toolset_name != "computer":
            continue
        result = {
            "type": "tool_result",
            "tool_use_id": block.id,
            "toolset_name": "computer",
        }
        if failed:
            result["content"] = NOT_EXECUTED
            result["is_error"] = True
        else:
            try:
                result["content"] = handle_computer_action(block.name, block.input)
            except Exception as err:
                result["content"] = f"Error: {err}"
                result["is_error"] = True
                failed = True
        tool_results.append(result)
    return tool_results
```

The revision yields one result per computer call, with no handler invoked once the flag is set.